**`allowed_domains` in the web search tool**

`allowed_domains` is a field in the web search tool's entry in a Messages API request. It limits search results to the sites that the developer names. When the request sets no restriction, nothing limits which sites Claude can search, and results may come from forum posts or reseller sites. The field suits work whose answers must rest only on trusted or official sources.

```json
{
  "type": "web_search_20260209",
  "name": "web_search",
  "allowed_domains": ["csagroup.org", "cwbgroup.org", "ontario.ca", "canada.ca"]
}
```